21 CFR 312.64(b) covers nonserious adverse events as well as serious ones. Section 8.3.5, Adverse Event Reporting, of the FDA clinical protocol template in Anthropic's clinical-trial-protocol skill quotes it as follows: "...The investigator must record nonserious adverse events and report them to the sponsor according to the timetable for reporting specified in the protocol". The duty falls on the investigator, the recipient is the sponsor, and the protocol sets the timing.